# How to diagnose an unexpected classic renderer in Claude Code and report it

Use these steps when you expected fullscreen rendering in the Claude Code CLI and the session opened in the classic renderer. One possible cause is a failed start, meaning that an earlier fullscreen session on the machine crashed before it had started successfully.

1. **Check the reason.** Run `/tui` without an argument and read the `Current renderer` line. It states that a failed start is responsible whenever that is the case.

2. **Don't rely on a startup message.** A fallback can be silent. For example, if you accepted the fullscreen startup dialog and the relaunched session crashed, Claude Code shows neither of its two failed-start lines, and it won't offer the dialog again on the same Claude Code version.

3. **Pick a renderer.** To stay where you are, run `/tui default`. After a failed-start fallback this records the classic renderer in the `tui` setting without a relaunch. To give fullscreen another try, run `/tui fullscreen`.

4. **Report a repeat failure.** A retry that again doesn't finish starting should be reported. Run `/feedback` inside Claude Code, or open an issue on the claude-code GitHub repo at https://github.com/anthropics/claude-code/issues.

5. **Name your terminal.** Put the terminal emulator's name and version in the report. Fullscreen rendering is a research preview that was tested on common terminal emulators, so less common terminals and unusual configurations may show rendering issues.